**Knowing what to type**

Elena, a technical product manager, has just linked her meeting history to Claude Code and is staring at the prompt. She assumes she has to learn a special search syntax before she can find anything.

With the Circleback plugin, the method once it is connected is to ask Claude natural-language questions about meeting data. Its marketplace listing suggests prompts such as these:

- "What did we discuss in last week's product meeting?"
- "Find all meetings with the engineering team this month"
- "What action items came out of my call with [client name]?"
- "Search my emails for discussions about the API integration project"

The bracketed part of the third prompt is a placeholder for an actual client's name. Elena can begin with the first prompt to revisit last week's product meeting, then use the fourth to search her email for the same topic by swapping in her project.